**Which setting defines trusted infrastructure for auto mode, and do I have to write every entry by hand?**

The setting is `autoMode.environment`. In Claude Code, auto mode's classifier reviews tool calls and blocks those it judges to be aimed outside your environment. The `environment` field of the `autoMode` block is where you name the repos, buckets, and domains that count as trusted. For most organizations it's the only `autoMode` field that needs setting.

You don't have to start from a blank page: the `/auto-mode-setup` command generates environment entries. Afterward, reviewing the actions that auto mode denied shows you what to add next.